**Q: Can a Claude Code hook tell what effort level the session is running at?**

It can, as of Claude Code 2.1.133. That release started passing the active effort level to hooks in two ways. One is the `effort.level` field in the JSON input that the hook receives, and the other is the `$CLAUDE_EFFORT` environment variable. A hook can use whichever is more convenient for the way it is written.

The environment variable isn't limited to hooks. Commands run through the Bash tool can read `$CLAUDE_EFFORT` as well, so a shell command such as this one prints the active level:

```bash
echo "$CLAUDE_EFFORT"
```